**Planning a token-rotation job: what to store and what to send**

Suppose a Java service refreshes its users' OAuth tokens and then writes the new values to Claude Managed Agents. The tokens live in credentials inside vaults, which supply MCP server authentication to sessions. Three details of the SDK's beta API shape the job.

**Two IDs per row.** Creating a credential needs one ID up front: `credentials().create(vault.id(), params)`. Rotating it needs two. The credential ID is the first argument of `credentials().update`, and the vault ID is set with `.vaultId(...)` on `CredentialUpdateParams`. Save both `credential.id()` and `vault.id()` when the credential is first made.

**Where the client settings went.** The OAuth client secret was supplied at creation, through `clientSecretPostTokenEndpointAuth("...")` on `BetaManagedAgentsMcpOAuthRefreshParams`, together with `clientId` and `tokenEndpoint`. The rotation below carries three new values: the access token, its expiry and the refresh token.

**One package for the parameter classes.** `CredentialUpdateParams`, `CredentialCreateParams` and all four MCP OAuth parameter classes share `com.anthropic.models.beta.vaults.credentials`. `VaultCreateParams` sits one level up, in `com.anthropic.models.beta.vaults`, and this job has no use for it.

```java
import com.anthropic.models.beta.vaults.credentials.BetaManagedAgentsMcpOAuthRefreshUpdateParams;
import com.anthropic.models.beta.vaults.credentials.BetaManagedAgentsMcpOAuthUpdateParams;
import com.anthropic.models.beta.vaults.credentials.CredentialUpdateParams;
import java.time.OffsetDateTime;

var newAuth = BetaManagedAgentsMcpOAuthUpdateParams.builder()
    .accessToken("xoxp-new-...")
    .expiresAt(OffsetDateTime.parse("2026-05-15T00:00:00Z"))
    .refresh(BetaManagedAgentsMcpOAuthRefreshUpdateParams.builder()
        .refreshToken("xoxe-1-new-...")
        .build())
    .build();

client.beta().vaults().credentials().update(credential.id(),
    CredentialUpdateParams.builder()
        .vaultId(vault.id())
        .auth(newAuth)
        .build());
```

The call changes the existing credential in place after each token refresh, so the job has no reason to call `credentials().create` again.